An automation engineer wants a script or AI agent to ask a running page what can be checked and what the outcome was, in structured form. He also wants to be sure the script sees what a person sees on the results screen.

The Verifiable React sample in Anthropic's anthropics/cwc-workshops repository exposes `window.__verify`, a structured, versioned API for machine consumers:

```js
__verify.manifest()       // every unit × fixture × verifier
__verify.current()        // structured result for what's mounted
await __verify.runAll()   // run the full matrix, return results
```

The first call lists every combination of unit (component or feature), fixture (render configuration) and verifier. The second reports on whatever is mounted, and the third runs everything. The dashboard at `/verify` is a human rendering of the same data, so agent and human see the same truth.